To take an incident from first notification to a tested fix, Insight Health put two agents with deliberately different access in its high-volume production alerts channel, as Anthropic described in September 2026. Claude Tag, the beta product that adds Claude to Slack, could see the codebase and Linear. Querying production data fell to the second agent, which ran on the company's Claude API organization covered by a Business Associate Agreement (BAA) and masked protected health information (PHI) before anything reached Slack. Insight Health built that agent on the Claude Agent SDK and called it Zeus.